A team that wants fewer blocked merges from Claude Security pull request reviews in GitHub Actions accepts a risk: a genuine CRITICAL or HIGH flaw rated at medium or low confidence gets through. That setting is `fail_on: confident-high`. A team that wants to catch more flaws, at the price of more blocked merges, chooses `fail_on: medium`. Either way, severity and confidence are judgments made by AI agents, and a finding's ratings may differ from one run to the next.